In the last review of a mobile feature, a designer asked whether tablets were included, an engineer assumed they were, and the product manager had privately ruled them out weeks before. Nothing in the document said so. She wants the next spec to prevent that argument.

When she asks Claude Cowork for a PRD (product requirements document), she should have it list what is in scope and what is out:

```
call out the goals and non-goals
```

Non-goals are the things the team decided not to do. Stating them next to the goals keeps scope honest, because they carry as much weight in review as the things the team decided to do. Cowork fills gaps with reasonable guesses, so before sending the PRD she reads both lists against what she said in Cowork's interview and fixes anything she did not decide.